Minutes after attaching the company's own cloud bucket to a new workspace, a developer at a parcel-tracking service has a deploy ready that would route every shipper's chat traffic there. The creation screen showed no errors, so the storage looks settled.

One check should come before the deploy. For a workspace with Enterprise Frontier Safeguards (EFS) on Claude Platform, the developer first confirms that the bucket change took effect, and only then sends real traffic. Attaching the bucket and the change taking effect are not the same moment.

The reason is where data lands in between. Until the change takes effect, Sealed Safety Data might go to Anthropic-managed storage, meaning storage that Anthropic runs, and not to the company's bucket. The parcel-tracking team makes this confirmation a gate in its rollout and holds the shippers' traffic back from the EFS workspace until the gate is passed.